Cyclists using a route-planning agent on the Claude API occasionally see a spinner that never ends. The agent already shows Claude the elapsed time on each turn, and the logs reveal that the endless waits happen when a call stalls.

Elapsed time is a signal, a count that Claude can see and pace itself to. A last-call message and a task budget are signals too. Nothing enforces any of them, so a signal alone does not hold when a call stalls.

Swapping the clock for a task timeout brings the opposite weakness. A timeout is a stop, enforced by the code and invisible to Claude, and a stop alone ends the task with no answer for the cyclist.

The two kinds work best together. The developer keeps the clock so that Claude can pace itself, and adds a task timeout in code, set above what healthy tasks need, for the stalled calls.